Claude Models on Google Cloud (Anthropic managed) calls for four checks when you migrate to it from Claude Models on Google Cloud (Google managed):

- **Features:** check feature support for each feature your code uses.
- **Location:** if you currently use a multi-region or regional endpoint, check which location the Anthropic managed offering uses.
- **Data retention:** review it before moving workloads that rely on a zero data retention (ZDR) arrangement.
- **Rate limits:** check them before moving production traffic.